**Resources outside the reach of `ant apply`**

`ant apply`, the Anthropic CLI command (2.18.0 or later) that syncs Claude Managed Agents resources from repo files, does not manage credentials, uploaded files or sessions. It covers agents, environments, skills, memory stores, vaults (as containers) and deployments. The three excluded kinds have other routes: `ant beta:vaults:credentials create` or an SDK for credentials, `ant files upload` with `--file` for uploads, and `ant beta:sessions create` or the SDK's `sessions.create()` for sessions.